**I'm new to this and writing an onboarding and offboarding script for our Claude Console organization. Which of the membership calls get special treatment?**

Three organization membership requests in the Admin API are *sensitive actions*, the label for requests that can change access, weaken protections, or move data. These three qualify because they change who has access:

```
POST   /v1/organizations/invites            (invite someone)
POST   /v1/organizations/users/{user_id}    (change a member's role)
DELETE /v1/organizations/users/{user_id}    (remove a member)
```

Your onboarding step that invites a new colleague and your offboarding step that removes a departing one are both on the list, and so is any role change in between. Have the script send them with an access token that has the `org:admin` scope, since API keys can't perform sensitive actions by default.